Between questions, a homework tutoring app tidies its transcript. It fixes typos in the student's earlier messages and rewrites old tool output into shorter form before the next request goes out.

When the conversation runs on the Claude API with thinking, that cleanup step should be removed. The `messages` history is meant to grow only at the end. The reason is preserved thinking, which ties each thinking block (the content block holding Claude's reasoning) to what came before it in the conversation. Within a tool loop, editing or rebuilding the thinking blocks themselves makes the API return a 400 error.

In Python, the tutor should change the list only by appending: the student's new message, each full response, and the tool results.

```python
messages.append({"role": "assistant", "content": response.content})
messages.append({"role": "user", "content": "I meant problem 4, not 5."})
```

A correction goes in as a new message, as the second line shows.